The events coordinator at a small community theater has a donor gala coming up. He needs to see who the supporters are, what past events looked like and what people have given, but he has never written a program and has no technical colleague to ask.

According to its listing in the Claude marketplace, the Blackbaud plugin is built for someone in his position. The listing says that the Blackbaud MCP server, the component that links Blackbaud to Claude, brings a user's nonprofit data into Claude's AI workspace. It describes the server as securely surfacing three kinds of information: constituent details, event records and donation insights. Constituents are the supporters in his records.

All of this happens, in the listing's words, "without writing a single line of code." He adds the plugin with the "Add to Claude" link on its marketplace page.